**Q: What are the moving parts of an agent team in Claude Code?**

There are four components in this experimental feature, which is off until you set `CLAUDE_CODE_EXPERIMENTAL_AGENT_TEAMS=1`.

The **team lead** is the main Claude Code session. It spawns the others and coordinates the work.

**Teammates** are separate Claude Code instances, and each works on the tasks assigned to it.

The **task list** is a shared list of work items. It serves agents that have the Task tools, while agents without them coordinate through messages.

The **mailbox** is the messaging system agents use to communicate with one another.

If you ask for three teammates to review a change, for instance, your session becomes the lead and three additional instances do the reviewing.